**Q: I always look up Claude Code auto mode denials with `claude auto-mode defaults`. Where's the full text for `[Destructive or Unwanted Actions]`? I can't find it in the output.**

You won't find it there. `[Destructive or Unwanted Actions]` is a policy name that the server-side classifier gives when it blocks a call, and the name is only a category. `claude auto-mode defaults` doesn't list its wording. The same goes for `[Sensitive Information Leakage]`, `[Unauthorized Access]`, `[Undermining Oversight]` and `[Unsanctioned Communication]`.

Your lookup habit does work for rules built into Claude Code: pass such a rule's name, without brackets, to `claude auto-mode defaults --label` to read it in full. For the five broad policies, examine the blocked call itself, either in the conversation or under **Recently blocked** in `/permissions` in your terminal session.